**Thread requests are smaller, so I figured they'd be cheaper and easier on rate limits. I also planned a cleanup job to delete finished threads. Sound plan?**

Both assumptions are off. Message threads do not change pricing or rate limits. What this beta (header `message-threads-2026-08-12`) gives you is smaller requests and a lower, steadier time to first token as a conversation grows.

A cleanup job has nothing to call, because no API exists to list, read, or delete a thread. The server deletes a thread no more than 1 hour after its last use. For deployment planning, threads are available on the Claude API, Claude Platform on AWS, Claude Models on Google Cloud (Anthropic managed), and Claude in Microsoft Foundry.